**AppArmor profile for bubblewrap: when Claude Code needs one**

An AppArmor profile for bubblewrap allows user namespaces for that program, which Claude Code's Bash sandboxing needs on Linux. Add one on Ubuntu in either of two situations: AppArmor stops bubblewrap, or sandboxed commands fail with `apply-seccomp: write /proc/self/setgroups`. The profile carries a security cost. Until you remove it, programs other than Claude Code can also use bubblewrap to get around Ubuntu's security restriction on user namespaces.